The built-in browser in Claude Desktop handled crashed pages better from v20.10192.0, released 2026-12-29. More tabs said that the page had crashed instead of staying white. Pressing Reload on such a tab then brought back what the user had typed in many forms, though the release promised this for many forms rather than for every one.